**Q: My understanding is that Grafana alert rules in one rule group share a single interval, and I can read or write the group as a unit. Correct? And can I export rules to a file format?**

That's correct on both counts. The grafana-api skill's reference (grafana plugin, anthropics/claude-tag-plugins) describes `GET/PUT /api/v1/provisioning/folder/{folderUid}/rule-groups/{group}` as acting on a whole rule group, which has a shared interval. `GET` reads the group and `PUT` writes it, addressed by the folder's UID and the group name.

For export, call `GET /api/v1/provisioning/alert-rules/export`, which produces YAML or HCL. The `format` parameter selects YAML like this:

```
GET /api/v1/provisioning/alert-rules/export?format=yaml
```